A transformation consultant has a client with ten ideas for using AI and a budget for three. She needs a way to guess which ones are likely to take hold.

The 2026 State of AI Agents Report gives three conditions under which AI deployment succeeds: model capabilities are strong, deployment barriers are low, and employee adoption is quick. It also names where adoption stays minimal: tasks that require regulatory approval, tasks that rest on dispersed tacit knowledge, and tasks that call for capabilities AI can't handle. She can sort the ten ideas against both lists, favoring those that meet the three conditions. The report offers this pattern to explain why usage clusters, noting that 44% of Claude's API traffic in Anthropic's 2025 Economic Index mapped to computer and mathematical tasks.